An ethics committee member reading a draft trial protocol asks the author what happens if participants' private details ever reach someone who should not have them. The clinical-trial-protocol skill in Anthropic's anthropics/healthcare repository answers this under confidentiality breach in protocol Section 10.3.

The breach is reported to the sponsor, to the institutional review board (IRB), and to the participants if identifiable. Mitigation measures are implemented. The relevant authorities are also notified, and which one depends on the framework: OCR (the Office for Civil Rights) for HIPAA, and the supervisory authority for the General Data Protection Regulation (GDPR). In the skill, HIPAA compliance applies to US studies, while GDPR compliance applies when a trial has EU participants or sites.